**Support case notes: three requests about Claude's Google Drive connector**

A help-desk volunteer at a company on Claude's Team plan handled three requests about the Google Workspace connectors, which give Claude access to a user's Gmail, Calendar, and Drive.

**Case 1: a long request felt heavy.** Marco asked Claude to compare a week of calendar events against related emails and Drive documents. The volunteer explained that a complex query like this may need several API calls to Google, and that the connectors are rate limited according to Google's API quotas.

**Case 2: an error named the account.** Dana saw "Please try again. You may need to reconnect with your Google Drive account." The volunteer had her click her Google connector to see its details, press "Disconnect," and confirm with "Disconnect" in the message that followed. On her next use of a Google Workspace feature in a chat, Claude redirected her to Google to re-authenticate. The fallback, had the error continued, was to remove the link from Google's side: open myaccount.google.com/connections, search for the Claude connection, click into its settings, and select "Delete all connections."

**Case 3: an admin expected more approvals.** The company's Google Workspace admin had already set Claude as a trusted app and asked whether live editing of Google Docs, Google Sheets, and Google Slides needed three more reviews. It did not. Live editing uses the same Claude for Google Drive app, so one approval covers every file type.